`anthropic_access` and `cmek_preserve` events, which Claude Platform's Access Transparency writes when Anthropic personnel view content or Anthropic preserves it, are delivered to the Compliance API feed within 2 business days of the action they record. The feed should therefore not be treated as a real-time alerting channel. Each event has two timestamps: `accessed_at` gives the time the access occurred, and `created_at` gives the time Anthropic recorded the event.